**Code review: customer tagging in a Python gateway**

The pull request adds end-customer attribution to a gateway that resells Claude API access. It uses user profiles, the records whose IDs tie requests to a particular customer.

```python
def handle(text):
    profile = client.user_profiles.create(
        name="Example Corp",
        access_type="passthrough",
        external_user_details={"reference_id": "cust-123"},
    )
    return client.messages.create(
        model="claude-opus-5-6",
        max_tokens=16000,
        messages=[{"role": "user", "content": text}],
        user_profile_id=profile.id,
    )
```

**The call shapes are correct.** `client.user_profiles.create` accepts `name`, `access_type` and `external_user_details`, and the returned object exposes its ID as `profile.id`. Handing that value to `client.messages.create` as `user_profile_id` is how a request gets attributed. `"passthrough"` suits Example Corp, which buys API access from us.

**Move creation out of the handler.** `POST /v1/user_profiles` isn't idempotent, and this code calls it for every message. Register the customer once at onboarding, store the `uprof_` ID on the customer record, and look it up in `handle`.

**Note for the TypeScript port.** The accessor changes casing: write `client.userProfiles.create(...)` where Python has `client.user_profiles.create(...)`.

**The planned Vertex AI test proves too little.** The description proposes sending one tagged request through Vertex AI and treating a successful reply as proof that the ID is valid. On Vertex AI, and on Amazon Bedrock too, a request can succeed without that confirming a match between the ID and a profile. Please drop that assertion.

**Reporting follow-up.** The ticket also mentions pulling the Admin API's legacy usage and cost reports through this client. No SDK includes them, so they need raw HTTP such as curl. The Usage and Cost Analytics API is a different API, reached under `client.beta.organization` as `.analytics.usage` and `.analytics.cost`.